**Does `memories.create` act like an upsert? I assumed a second write to the same path in a Claude Managed Agents memory store would replace the first.**

No, it never overwrites. In the Python SDK, `client.beta.memory_stores.memories.create` creates a memory (one text file in the store) at the `path` you give it. When that path is already occupied, the call returns `409` with `memory_path_conflict_error`, and the error includes `conflicting_memory_id`, the ID of the memory already sitting there.

To change the existing file, pass that ID to `memories.update`, which addresses a memory by its `mem_...` ID:

```python
client.beta.memory_stores.memories.update(
    memory_id,
    memory_store_id=store.id,
    content="Dates are ISO-8601.",
)
```

Memory stores are in public beta under the `agent-memory-2026-07-22` header, which the SDK adds for you.